Exotool's listing in the Claude plugin marketplace attaches a condition to deployment. The complete code of an app built with the plugin can be deployed only on plans that include deployment. Exotool is the plugin for building Progressive Web Apps (PWAs) by describing them: Claude designs the app, and Exotool compiles it into device-side code and server-side code.